# Onboarding note for a new administrator of self-hosted Claude Managed Agents

Welcome to the team that runs our self-hosted Claude Managed Agents server. Start with access. An organization requests self-hosted Claude Managed Agents from its Anthropic account team. If you are a member of a Claude Console organization that already has access, sign in to the Claude Console and switch to that organization.

The procedure to learn first is a database restore that keeps paused agents paused. Restoring a backup returns the server to the moment of that backup, so every pause, forced stop, archive and delete made since then is reversed. An agent that someone paused after the backup is no longer paused. Your job is to keep sandboxes from starting until you have repeated those actions. You need an administrator's credential and a terminal, both set up the same way as for pausing an agent.

Learn the order in which things return after the backup is restored:

1. The servers start alone.
2. You pause the agents again and redo the other later changes.
3. You copy `/workspace` files and set workspace retention to `0`.
4. Workers and sandboxes start.
5. You start a session with an agent that isn't paused. If it can run a command, the applications that call the server start again.

One gap in this protection is easy to miss. Stopped sandboxes don't silence an agent completely, because unfinished turns can restart at item 1, together with their model and MCP calls. When an agent must not use a vault credential even for a few minutes, revoke that credential before the restore, at the service that issued it.